# How to limit Claude Code to organization-managed mods with `sec-default`

A mod is a Claude Code plugin whose behaviour lives in a hooks module. `sec-default` is the mod shipped inside Claude Code that keeps an organization's controls out of reach of the plugins a person installs. An administrator can give it four options: `allowManagedModsOnly`, `forceHotReloadPrompt`, `allowModsToOverrideDenyRules` and `allowModsToWriteUserSettings`. These steps turn on the first.

1. Add the option to managed settings, under `pluginConfigs`, then the plugin's id, then `options`:

```json
{
  "pluginConfigs": {
    "cc-plugin-sec-default@builtin": {
      "options": { "allowManagedModsOnly": true }
    }
  }
}
```

2. Spell the id `cc-plugin-sec-default@builtin`, the only spelling the plugin reads. The earlier id, `sec-default@builtin`, is accepted by the CLI only for a restriction in a host's `--managed-settings`.
3. Where managed settings define `prependPlugins`, name this plugin in that list, or the option does not apply. The rule exists only where `sec-default` is seated.
4. Check every value under `pluginConfigs`. The option is on unless absent or `false`, so `"true"` or `1` still locks. A `null` or an object in any entry makes the CLI ignore the whole `pluginConfigs` key with a settings warning, and the option reads as unset.

Once it is on, only mods deployed through managed settings and mods built into Claude Code load. A hooks module that a person installed, named with `--plugin-dir` or keeps in their mods folder stays out at each load or reload, while one already running continues until then. Settings hooks, status lines and `/goal` are untouched. `claude plugin test` is outside the rule, since it runs tests in an engine of their own and loads nothing into a session.

The option fails closed: an unreadable policy keeps every person's mod out at load, except a plugin that uses nothing and sits outside a dev-mods folder.